**A colleague's shared skill and an outdated install**

Marisol writes technical manuals and uses Claude Code in her terminal. She keeps her house style rules in a text file and pastes them in at the start of each session. A colleague tells her he has packaged the same rules as a skill and suggests she use that, but her laptop still runs a build from early October 2025.

The feature her colleague means is Claude Skills, and the version number decides whether she has it. Claude Code 2.0.20, released on October 16, 2025, added support for Claude Skills, so her early October build predates it. Marisol can check her installed version like this:

```bash
claude --version
```

If the number is lower than 2.0.20, she needs a newer Claude Code before her colleague's skill is supported.